The pull request review crew from anthropics/claude-quickstarts installs into GitHub Actions in three steps. First, copy the `pr-review-crew/` folder into your repository as `tools/pr-crew/`, leaving out `tinyshop/` and `tests/`, since your own pytest run would otherwise collect their tests. Second, copy `ci/review.yml` to `.github/workflows/review.yml`. Third, add your Anthropic API key as the repository secret `ANTHROPIC_API_KEY`.